Four gaps in a supplier-caused flag stop sourcing outright in the claude-for-manufacturing plugin. No named supplier (`supplier_id` missing) means no determination exists. A missing `part_revision` leaves the revision check unable to clear. An omitted `evidence_against` field shows that the producer, `root-cause-capa`, did not follow its own ranking discipline. An `approval_state` other than `approved` leads to the flag being reported as an unapproved finding, with the person who needs to own it named. The skill that blocks in each of these cases is `supplier-quote-request`.